Weak evidence that a supplier caused a quality problem is enough to look for other sources, but it is not presented as a proven failure. A supplier-caused flag marked `confidence: low` leads to a search for alternate suppliers that is explicitly labelled exploratory, so nobody reads it as a reaction to an established fault. Claude takes this approach under `supplier-quote-request`, the supplier quoting skill in the Claude for Manufacturing plugin.